`renew_before` and `ca_file` are among the additional settings for a model gateway and its short-lived tokens on a self-hosted Claude Managed Agents server. A model gateway is a service you run that receives the server's model calls, and the `oauth_exchange` supplier obtains its short-lived tokens. To look these settings up, use two tables in the Configuration reference: model gateway settings and short-lived token settings.